After each render, an animation studio's agent should remove the intermediate frame files. The task text says only "finish the job", and the server keeps refusing the removal step. The developer wonders whether clearer wording would matter.

It can. With the `auto` permission policy of Claude Managed Agents, the server evaluates every tool call, and it counts two kinds of text as the developer's intent: `user.message` events and the description of a `user.define_outcome` event. Writing there that the files in the temporary frames folder are meant to be deleted can lead the server to allow a call it would otherwise deny.

Two limits apply. Some calls are evaluated as high-risk regardless of what the text says. End-user text relayed through either event counts as intent too, so tools an untrusted user should not run without review need `always_ask`.